`IReadOnlyDictionary<string, JsonElement>` is the C# type in which a tool call's input reaches your approval code for Claude Managed Agents (beta). Together with the tool's name, it is what you inspect when a call is paused. The decision logic is yours to write: show the call to a person, or apply a rule of your own. Deny when no one is watching the run, and never allow all paused calls.

```csharp
bool Approve(string name, IReadOnlyDictionary<string, JsonElement> input)
{
    Console.Write($"Allow {name}({string.Join(", ", input.Keys)})? [y/N] ");
    return Console.ReadLine() == "y";
}
```